# Troubleshooting Claude Code: "is not a recognized model id"

**Symptom**

```text
Model "Sonnet5" is not a recognized model id. Did you mean 'claude-sonnet-5'?
```

**Cause**

Claude Code was told to switch models with a string that it can't use as a model. It sent no request, refused the switch, and left the session on the model it already had. The string came from one of three places: the Agent SDK's `setModel()` method, an app that runs the Claude Code CLI for you (such as the Desktop app), or a device connected through Remote Control. In the message above, an app sent the display name `Sonnet 5`, and the error repeats it with the space removed.

**Reading the hint**

The last sentence names the alias or model ID that matches most closely. If nothing comes close enough, you see `Run /model to see available models.` Sessions started by the Desktop app show `Switch to a different model.` in that case.

**Fix**

1. Run `/model` with no argument. The picker lists the models available to your account.
2. Pass the alias or ID shown there.
3. If your alias is supported only by a newer Claude Code version, run `claude update` in your shell, or pass the model's full ID. The server can still demand a minimum Claude Code version for that model, which it reports as "Claude Code does not support this model".

**If a bad value keeps returning**

Versions before v2.1.200 saved the unrecognized string and failed on the next request with "There's an issue with the selected model". The model-ID check doesn't repair a value saved by those versions. Remove the stale value from the locations where you set your model.